**Q: Zoom Meeting SDK 102011, 102012, 102014. Fixes?**

The first two are client version errors with a shared fix. Code 102011 means the client version is lower than the minimum required, and 102012 means it is higher than the maximum allowed. For both, the Windows Meeting SDK troubleshooting guide in the partner-built Zoom plugin (anthropics/knowledge-work-plugins, based on SDK v6.7.2.26830) says to download the latest SDK. That advice holds even for 102012, where the version is reported as too high.

Code 102014 concerns a token: the conference token expired, and the fix is to get a new token.